**Q: I'd like to keep our EFS bucket tidy with a short expiry. If my team is still working through a Safety Case when the time runs out, does the file wait for us?**

It doesn't wait. For Enterprise Frontier Safeguards (EFS) customer-owned storage on Amazon S3, which is in beta, `ReviewExpiryDays` in the CloudFormation template (`review_expiry_days` in the Terraform file) sets the days after which Safety Case files and your team's responses expire. A file expires on that schedule even when its review isn't complete. Ask your Anthropic account team before you choose a low number. For comparison, the default is 2,555 days, about 7 years.